Odette builds media tools for a sports coaching company. One job is a server process with no screen that joins a live video session and captures the raw stream. Another is a PC application for coaches that feeds its own media into a session. She asks which platform suits each.

According to the `build-zoom-video-sdk-app` skill in the Zoom plugin for Claude, the Linux and Windows versions of Zoom Video SDK are both C++ SDKs, and both support raw media capture and injection. They differ in aim: Linux is for headless bots, and Windows is for desktop applications.

Her server process fits Linux, covered in `linux/SKILL.md` and `linux/linux.md`, with the API in `linux/references/linux-reference.md` and a preflight and debugging checklist in `linux/RUNBOOK.md`. The coaches' app fits Windows, covered in `windows/SKILL.md` and `windows/references/windows-reference.md`.